**Diagnosing a failed model run in a trace**

When a model run fails inside a Messages API request or Managed Agents session, the Claude API records the cause on that run's OpenTelemetry span. A value such as `rate_limit_error` is the error type. If no error response came back at all, the value is `api_error`. Where the advisor tool made the request, the value is taken from the `error_code` of its error result. Look for all of these in the `error.type` attribute of the `anthropic.model_request` span.